The engineering lead of a procurement platform has approval to train Claude on the company's own vendor contracts, because its generated summaries don't yet meet the legal team's standards. She needs a project plan with clear stages before assigning work.

Training Claude on a custom dataset is called fine-tuning, and it is currently offered only through Amazon Bedrock. For legal summarization, it runs in four steps:

1. Identify errors by collecting cases where Claude's summaries are inadequate.
2. Curate a dataset from those cases, placing each original contract beside its corrected summary.
3. Perform fine-tuning, which retrains the model on that dataset and adjusts its weights and parameters.
4. Improve iteratively, adding new examples where Claude has underperformed as it keeps producing summaries.

The fourth stage belongs in her plan as recurring work, since fine-tuning is not done just once.